"If the agent's commands run on our servers, do we also have to host the part that decides the next step and recovers from failures?" A site reliability engineer asks this while estimating how much new software his team would have to operate.

For Claude Managed Agents with self-hosted sandboxes, the answer is no. Anthropic's May 19, 2026 announcement of the feature, in public beta, splits the work in two. Tool execution moves to the customer's own configured environment, either on its infrastructure or with a managed sandbox provider. The agent loop, the component that handles orchestration, context management and error recovery, stays on Anthropic's infrastructure. His estimate therefore covers the sandbox environment where tools run, and leaves out orchestration, context management and error recovery, which Anthropic continues to run.